**Does Enterprise Frontier Safeguards only kick in for the top-tier models, or for any Claude model I call? And what about files I upload?**

The model makes no difference. In a workspace configured for Enterprise Frontier Safeguards (EFS), a beta Zero Data Retention offering, requests to the Messages API are covered regardless of which model they call. Uploads are another matter. EFS does not extend to data that Claude Platform features store for their own use, and Files API uploads are one such case. Other examples are code execution containers, Batch API results, and Claude Managed Agents sessions. The exclusion applies even when the feature is used within a Messages API request, so a covered request can still involve stored data that EFS doesn't reach.